Platform support for strict tool use, which enforces JSON Schema on Claude's tool inputs via `strict: true`, is stable across all seven listed platforms. They are the Claude API, Amazon Bedrock, Amazon Bedrock (bedrock-runtime), Claude Platform on AWS, Claude Models on Google Cloud (Anthropic managed), Claude Models on Google Cloud (Google managed) and Microsoft Foundry. None of the seven lists the feature as beta.